Advance sign-up was needed for office hours, whereas seeing a demo only meant dropping by between sessions. Those were the arrangements at Code w/ Claude 2026 Tokyo, where both demos and office hours were on offer all day. Alongside them, the event's scheduled program included a workshop and talks divided between a Founder stage and a Builder stage.